**Knowing the size is half the job (Python)**

Calculating that a 1075×1520 A4 scan should be 924×1307 for a standard-tier Claude model changes no pixels. An image library has to perform the scaling before the upload to the Claude API. Anthropic's reference helper below returns only the two numbers. In Pillow, applying them takes a single line, `image.resize(resized_size(*image.size))`, which uses the standard-tier defaults.

```python
import math


def count_image_tokens(width: int, height: int) -> int:
    return math.ceil(width / 28) * math.ceil(height / 28)


def resized_size(
    width: int,
    height: int,
    max_edge: int = 1568,
    max_tokens: int = 1568,
) -> tuple[int, int]:
    def fits(w: int, h: int) -> bool:
        return (
            math.ceil(w / 28) * 28 <= max_edge
            and math.ceil(h / 28) * 28 <= max_edge
            and count_image_tokens(w, h) <= max_tokens
        )

    if fits(width, height):
        return (width, height)
    if height > width:
        resized_h, resized_w = resized_size(height, width, max_edge, max_tokens)
        return (resized_w, resized_h)

    aspect_ratio = width / height
    lo, hi = 1, width
    while lo + 1 < hi:
        mid = (lo + hi) // 2
        if fits(mid, max(round(mid / aspect_ratio), 1)):
            lo = mid
        else:
            hi = mid
    return (lo, max(round(lo / aspect_ratio), 1))


print(resized_size(1075, 1520))  # (924, 1307)
```